**Q: New here. Whose name goes on the completion badge in Claude Academy? Nobody asked me for one, and after passing the last quiz I don't even see a badge.**

Normally there's nothing to enter. When you pass a course's final required quiz, Claude Academy issues the completion badge automatically and puts your Claude account name on it.

Sometimes Academy can't fill the name in. In that situation the badge may be missing from the Your learning page until you claim it: open the course, claim the badge, and type your name when prompted. You won't need to repeat any quiz, because Academy stores your quiz passes and none of your work is lost.